**Release plan review: deploying connector sign-up while the app is limited to test users**

The plan below covers sign-up from your connector, part of the Signing in with Claude beta, in which Claude offers **Continue with Claude** to people adding the connector. The OAuth app's **Who can link** setting reads **Test users only**.

> 1. Add the Claude sign-in button to the login page for all visitors.
> 2. Deploy to staging and open the connector's test page.
> 3. Have Marcus sign up with his own Claude account.
> 4. Hide the button at launch, since the dialog box handles sign-up.

**On item 1:** While the app accepts test users only, every other visitor would get a button that fails for them. Show it only to testers, for example by checking a cookie, and confirm that the login page treats Marcus's browser as a tester's. Add his email address to **Test users** before deploying.

**On item 2:** Deploy to the authorization server that the listing uses. Then find the connector under **Connectors** on the app's **Settings** tab in the Claude Console. **Test sign-in** opens the page as your Console account. Marcus is using a different account, so select **Copy test link** from the row's menu and have him open the link.

**On item 3:** Sign-up through **Connect** and **Continue with Claude** is one of three paths, and it should show the same pages as the test server. After logging out, he clicks **Test again** and **Continue with Claude**. After logging out once more, he clicks **Test again**, **Use a different login**, and the Claude button on our login page. Both should land in the account he just created.

**On item 4:** Reverse this. Before requesting review, show the button to everyone, because people who signed up through the dialog box need it to sign in again.